Institutional-scale investment analysis previously called for a large technical department. Anthropic's customer case study reports that small teams became able to carry out such work through the platform of BlueFlame AI, which is built with Claude. One listed result is automated comparison: hundreds of companies are compared at the same time through BlueFlame's use of Claude.